"A universal concierge for complex businesses" is the tagline of a plugin in the Claude marketplace on claude.com. That plugin is Lorikeet, from the platform of the same name, whose AI agents work across voice, chat and email. Someone who wants it in Claude can add it from the marketplace page through the link labeled "Add to Claude", which opens in a new tab.